Engineering triage at Eve Legal used to take three to four hours and dropped to minutes, according to Anthropic's case study on the legal AI company. The process now starts with a support ticket or production incident arriving in Slack. An isolated environment is created, and inside it Claude agent loops debug the problem and open a merge request. Eve, which builds Claude Code into all of its engineering workflows, calls this internal developer productivity system Wall-E.